Suppose a safety review at Anthropic confirms that a message contains severely harmful content and an ongoing investigation needs it. In that rare situation, Anthropic may hold the specific content after the standard retention window would have ended. Organizations with Access Transparency enabled on Claude Platform get a record when this happens, because preservation counts as a customer-visible action. The record is an activity written to the organization's Compliance API Activity Feed, and its type is `cmek_preserve`.